**Making stars, circles, lines and rectangles for a Slack GIF from scratch**

A star or triangle in a GIF frame can be drawn as a polygon from a list of coordinate pairs, after `draw = ImageDraw.Draw(frame)`:

```python
points = [(x1, y1), (x2, y2), (x3, y3), ...]
draw.polygon(points, fill=(r, g, b), outline=(r, g, b), width=3)
```

Circles and ovals come from `draw.ellipse([x1, y1, x2, y2], ...)`, rectangles from `draw.rectangle([x1, y1, x2, y2], ...)`, and lines from `draw.line([(x1, y1), (x2, y2)], ...)`. These PIL ImageDraw primitives, styled through `fill`, `outline` and `width`, are what Anthropic's slack-gif-creator skill prescribes for from-scratch graphics.